A Python function called `safe_replace` shows one way to carry out `str_replace` requests from the Claude API's text editor tool (`str_replace_based_edit_tool`). It reads the file as UTF-8, counts occurrences of the old text, and writes only when the count is one. Zero or several occurrences produce an error string and no edit.

```python
def safe_replace(file_path, old_text, new_text):
    """Replace text only if there's exactly one match."""
    with open(file_path, "r", encoding="utf-8") as f:
        content = f.read()

    count = content.count(old_text)
    if count == 0:
        return "Error: No match found"
    elif count > 1:
        return f"Error: Found {count} matches"
    else:
        new_content = content.replace(old_text, new_text)
        # Write ? for invalid Unicode, since an error here would leave the file empty
        with open(file_path, "w", encoding="utf-8", errors="replace") as f:
            f.write(new_content)
        return "Successfully replaced text"
```